**I'm new to this API and I'm writing my first request to delete a Claude Tag Bundle credential. Which version and beta headers am I supposed to attach?**

The Claude API's beta Delete Bundle Credential endpoint (`DELETE /v1/organizations/claude_tag/bundles/{bundle_id}/credentials/{credential_id}`) accepts two such headers, and both are marked optional. `anthropic-version` takes a string. `anthropic-beta` takes an array of AnthropicBeta values. Anthropic's example request for this endpoint includes both, with these values:

```
anthropic-version: 2026-10-21
anthropic-beta: experimental-claude-tag-2026-10-21
```

The same example also carries the API key in an `Authorization: Bearer $ANTHROPIC_API_KEY` header. Keep in mind while testing that a successful request permanently deletes the credential.